**Trying a capability that has not reached general release**

A developer maintains a recipe-planning app written in TypeScript. She has heard that a Claude capability she wants is open for early testing, but her ordinary `client.messages.create()` call has nothing that switches it on.

What she is looking for is a beta feature. Claude Platform makes beta features available before general release so that developers can test new functionality and give early feedback. The Anthropic TypeScript SDK (`@anthropic-ai/sdk`) reaches most of them through the client's `beta` property, so her call becomes `client.beta.messages.create()`.

Changing the method is one of two steps. To turn on a particular feature, she also adds its beta header value, the string that identifies the feature, to the `betas` field of the message request. For the context editing beta, for example, that field reads `betas: ["context-management-2025-06-27"]`.